**Pasting GitHub issues into chat by hand**

Priya manages a product team, and every Monday she copies a dozen issue threads from GitHub into Claude Desktop to get a summary. Her company deploys Claude Desktop on third-party inference (3P), so conversations go to the organization's own inference provider.

Her administrator can end the copying by connecting Claude Desktop to GitHub. On 3P, Claude works with an organization's repositories, issues, pull requests and more through github-mcp-server, GitHub's open-source MCP server. It is reachable in two ways: the remote connector uses the copy that GitHub hosts, and the local connector uses a copy built into the desktop app.

In both cases Priya's device talks to GitHub, and neither GitHub data nor tokens pass through Anthropic's infrastructure. Whatever Claude reads from GitHub does become part of the conversation, which goes to the company's inference provider.